**How far to trust an event payload**

When an agent receives the content of an upstream event, such as a Slack message or a GitHub push, through the Model Context Protocol (MCP), that content has the standing of a tool result: it is untrusted data. The identity that authorizes event access is likewise shared with tools, namely the same MCP principal. Both rules come from SEP-3415 (created 2026-10-05), which defines the Events extension from protocol revision `2026-07-28` onward.